**Worked example: a scheduled Celigo flow into Postgres**

Suppose a developer needs to move records from one system into a Postgres database on a schedule, and has the Celigo plugin from the Claude marketplace. The steps below match each part of the job to a skill or command in the plugin.

1. **Plan first.** The developer runs /celigo-plan-integration with the requirements: systems, data, schedule, and error handling. The result is a bottom-up build order. Nothing is created at this stage, because the command is design only.
2. **Build the flow.** A Celigo flow is a pipeline that moves data from source systems to destination systems on a schedule or in response to events. The building-flows skill builds flows, and its topics include scheduling, chaining, and error management.
3. **Map the fields.** The /celigo-mapping command builds a Celigo field mapping (Mapper 2.0 / Transformation 2.0). It handles extracts, lookups, conditionals, and response mapping.
4. **Write the SQL.** For the database import, /celigo-sql writes SQL with the right dialect and Handlebars. Postgres is one of six databases it names for a Celigo RDBMS export or import; the others are Snowflake, SQL Server, MySQL, Oracle, and BigQuery.
5. **Fix an expression.** If a Handlebars expression in the mapping or the SQL needs to be written or corrected, /celigo-handlebars authors or debugs it using the helper catalog. The same command also handles expressions in an HTTP body, URI, filter, or file path.